Two weeks after releasing a single, an independent songwriter cares about that one song more than his whole catalogue. He wants its numbers, the playlists it has reached and a look at the charts. In the Viberate music data plugin, available through the Claude marketplace on claude.com, four tools have names that begin with `get_track`:

- `get_track_chart`
- `get_track_details`
- `get_track_metrics`
- `get_track_spotify_playlists`

His three questions match three of the names: `get_track_metrics` for numbers, `get_track_spotify_playlists` for playlists on Spotify and `get_track_chart` for charts. The fourth, `get_track_details`, completes the group. The plugin also lists `search_tracks` among its search tools. According to its marketplace listing, the plugin's data covers millions of artists and tracks.